**Timeline: a skill change from first case to future surfaces**

This sequence arranges the practices that Anthropic's commerce agents guide (September 2, 2026) recommends for an agent built by many teams. A skill is a procedure the agent learns.

**Case design.** The team works with subject-matter experts who see failures firsthand, in groups such as Product, Legal, Merchant Ops, Customer Care, and Category Management. Real failures make the best evals, the guide says, and 50-100 cases per user flow is a good starting point. Production transcripts supply tricky cases, and coding agents can generate more cases and adversarial variants.

**Contribution.** The skill arrives with its cases, among them negative cases and boundary cases against neighboring skills.

**Pull request.** The full suite is too slow and expensive for every pull request, so CI runs the highest-traffic requests and every safety case, plus the skill's own cases and its neighbors' boundary cases. A tool change would instead add every case that calls the tool. A shared prompt change would run the full suite, because everything reads the system prompt. The recommended gates are pass rate over a few trials, cache hit rate, and cost per turn.

**Nightly and before each release.** The full suite runs and catches cross-team regressions.

**Rollout.** As one deployment unit, the agent delivers a bad change to every user at once. Prompt and skill changes reach a canary cohort first, and a switch can turn off one skill without a deploy.

**Before peak periods.** The agent is frozen like other systems.

**Later, by the authors' forecast.** The architecture outlasts the chat panel. Voice and proactive action on a fare drop are presentation-layer projects for a team with the evals and tools. Further out, provenance, staging, and approval rules let a business open its tools safely to agents shopping for users.